**Covered Models and the qualification for zero data retention**

Covered Models carry a 30-day data retention requirement on the Claude API. An organization avoids that requirement only if it qualifies to use these models with zero data retention. This sets Covered Models apart from Anthropic's general default, under which conversation content, meaning a customer's prompts and Claude's outputs, is not retained.